**We rewrite the system prompt each turn. Is `"drop_block"` a fine default?**

*Our agent on Claude Fable 5.2 (Claude API) refreshes `system` before every call. Setting `prefix_mismatch_behavior` to `"drop_block"` made the 400s vanish, so I'd like to call it done.*

That hides the problem and keeps you paying for it. `"drop_block"`, sent under `thinking.block_binding` with the beta header `anthropic-beta: thinking-binding-controls-2026-08-01`, discards thinking blocks whose preceding content changed. With a change on every turn, each turn loses the thinking from earlier turns, so the extra cost recurs.

The setting has two intended uses: keeping existing conversations going while they hold a change you're fixing, and a planned drop, such as after your own summary of the conversation. For your agent, stop editing earlier content and send the update at the end of the conversation.